About 120 raw findings were condensed into 23 open issues and 14 resolved ones in a write-up of the product problems that Anthropic's enterprise customers had reported over one week. Claude drew on the incident, escalation, support, and product-feedback channels in Slack and posted the report, arranged by product area with a summary and thread link per issue, after roughly 50 minutes. A request to check its work turned up 15 more. Anthropic's August 2026 article says Steph Soderborg ran this job with Claude Tag.